`/create-docker-mcp-tunnel`, from the mcp-tunnels plugin, divides its work into two kinds: local commands that Claude runs, and Claude Console actions that only the user can perform, namely creating the tunnel and uploading the CA. Its instructions ask Claude to be a careful operator who explains each step briefly, runs the commands, checks the output, and stops with a clear diagnosis if something fails. The frontmatter limits the tools to this list:

```
allowed-tools: [Bash, Read, Write, Edit, AskUserQuestion]
```